**When to set `always_ask` on a Managed Agents custom tool**

`always_ask` is the `permission_policy` to choose for a new Claude Managed Agents custom tool in three situations: a person must approve the call, you can't undo the tool's effects, or end-user text relayed to the agent should not by itself make the tool run. Outside these cases the recommendation is `auto`, provided the client that serves the tool checks `evaluated_permission` on each `agent.custom_tool_use` event before running anything.